**Since a pushed authorization request never touches the browser, I put the PKCE code verifier in the body too. Fine for Sign in with Claude?**

Take it out. The request to `https://auth.claude.com/v1/oauth/par` carries `code_challenge`, which is derived from the verifier, along with `"code_challenge_method": "S256"`. The verifier stays with you:

```python
import secrets
from authlib.oauth2.rfc7636 import create_s256_code_challenge

code_verifier = secrets.token_urlsafe(64)  # store in the user's session
code_challenge = create_s256_code_challenge(code_verifier)  # send to /v1/oauth/par
```

Save `code_verifier` in the user's session with `state` and `nonce`. You send it to `auth.claude.com` later, in Step 3, when you exchange the authorization code for the ID token. Sign in with Claude is a beta service, so parameters may change.